A finance analyst needs several hundred thousand deals exported from Salesforce into a file for a yearly revenue model. A Bulk API 2.0 query job, which runs asynchronously, does this. As documented in the salesforce-api skill of Anthropic's claude-tag-plugins repository, she creates it with `POST /jobs/query` and a body of this shape:

```
{operation:"query"|"queryAll", query:"SELECT ..."}
```

The `query` value is a SOQL statement, written in Salesforce's query language, for example `SELECT Name, Amount, CloseDate FROM Opportunity`. She polls `GET /jobs/query/{jobId}` for status and then downloads CSV from `GET /jobs/query/{jobId}/results`. That download accepts the parameters `locator` and `maxRecords`. Pagination runs through the `Sforce-Locator` header, the continuation token for bulk query results, so her script should read that header and keep requesting pages to collect the full export.